A financial professional who analyzes markets, researches companies and makes investment decisions needs essential data sources close at hand. Anthropic's offering that puts those sources behind one unified interface, and that includes Claude Enterprise with capabilities specialized for financial analysis, is called Claude for Financial Services. Its scope has a stated limit: it serves research and analysis, not investment advice.